**Making sure an unattended check never asks anyone to sign in**

Tomás runs release checks for a ticketing startup on an unattended build agent. He wants a guarantee that checking the company's OAuth-protected MCP (Model Context Protocol) server never launches a browser or waits for a person.

The MCP Inspector CLI has a flag for CI: `--stored-auth-only`. With it, the CLI never starts interactive OAuth, never starts a step-up (a re-authorization for more scopes), and never opens a browser automatically. If tokens are present in the Inspector's shared store, it uses them. If not, it fails immediately with the error code `auth_required`, which is exit code `3`.

```bash
mcp-inspector --cli --config ./ci-servers.json --server my-server \
  --stored-auth-only --method tools/list
```

Without a global install, Tomás would run `npx @modelcontextprotocol/inspector` in place of `mcp-inspector`.